**"Accumulating fluff"**

"Accumulating fluff" describes what happens to a prompt over many rounds of eval hill-climbing on a Claude-powered app when nothing is pruned. A sediment of vague, unfalsifiable advice builds up, and it does harm in two ways: it costs tokens, and it dilutes the instructions that matter. The countermeasure is a de-fluff pass, performed in every round of the loop so that the buildup does not form.